A support engineer at a small software company gets a report that the share button in their Zoom app does nothing on one customer's computer. Before digging further, she wants to know whether that customer's Zoom client offers the feature at all.

The Zoom Apps SDK (`@zoom/appssdk`) has a method for this question. `zoomSdk.getSupportedJsApis()` checks which APIs are available in the current Zoom client and returns an object with one field, `supportedApis`, an array of API names. The API reference in the Zoom plugin for Claude lists it under Initialization:

```javascript
const { supportedApis } = await zoomSdk.getSupportedJsApis();
// Returns: { supportedApis: ['getMeetingContext', 'shareApp', ...] }
```

She can look through the returned array for `'shareApp'`. If the name is there, that client has the API available.